# Troubleshooting: `Extra inputs are not permitted` in Claude Code

**Symptom**

```text
API Error: 400 ... context_management: Extra inputs are not permitted
```

**Meaning.** Whichever endpoint received the request refused one of its fields as an input it does not accept. The endpoint names the field in its message, which here is `context_management`.

**Cause.** Some fields in Claude Code's request bodies are beta-only, including `context_management` and the `defer_loading` field used by tool search. Claude Code pairs them with an `anthropic-beta` header that switches them on. A gateway, meaning a service that relays requests between Claude Code and the model endpoint, can break this pairing in two ways:

- It passes the body along but drops the header, so the API meets fields it does not recognize.
- It sends the Anthropic-format body to an upstream service with a different schema, and that upstream rejects the fields.

**Fixes**

1. Check your version when the named field is `context_management`. From v2.1.304, Claude Code reacts to this rejection by sending the request one more time with that field left out. Earlier versions made no retry, so update to v2.1.304 or later:

   ```bash
   claude update
   ```

2. When the gateway is removing the header, change its configuration so that `anthropic-beta` is forwarded.
3. As a fallback, set the environment variable `CLAUDE_CODE_DISABLE_EXPERIMENTAL_BETAS` to `1`. It has to be set before you launch Claude Code:

   ```bash
   export CLAUDE_CODE_DISABLE_EXPERIMENTAL_BETAS=1
   claude
   ```

The error and its recovery steps are the same in the CLI, the Desktop app and cloud sessions, all of which wrap the same Claude Code CLI.